`~/Desktop/claude-for-msft-365-install-setup.md` is the setup log kept by the `/claude-for-msft-365-install:setup` command, which configures the Claude Office add-in to call an organization's own cloud. The command tells Claude to resolve `~` for the admin's platform and, if the log exists, to read it before anything else, because Claude may be resuming an earlier run and can skip completed steps. Every run gets a new heading in this form, and Claude appends each command and its captured output (IDs, URLs) under it as the work proceeds:

```
## Run — <timestamp>
```